Wen is building an admin dashboard where colleagues edit Claude Tag network rules. After a save, she wants the screen to show the rule's current state, and she needs to know what the API hands back.

Update Bundle Domain, a beta Claude API endpoint, returns a `BetaClaudeTagBundleDomain` object, which represents the Bundle's network rule. An example 200 response looks like this:

```json
{
  "id": "apr_01SvpyRQK3nN6eH9uhRA7n1q",
  "action": {"type": "allow"},
  "bundle_id": "capp_011CZkZjLP1cWxj5EtMmdgbq",
  "created_at": "2026-12-01T17:00:00Z",
  "match": {
    "condition": null,
    "hosts": ["example.com"],
    "methods": ["GET", "HEAD", "OPTIONS"],
    "path_patterns": ["^/docs(/|$)"],
    "ports": [443]
  },
  "read_only": false,
  "type": "bundle_domain",
  "updated_at": "2026-12-01T17:00:00Z"
}
```

Wen can fill her table row from `action` and the contents of `match`, and show `created_at` and `updated_at` beside it. The `id` is a stable key for the row, because an update preserves the rule's identifier.